"Can you track this every week" never mentions a report, yet it is a request for recurring numbers. The same goes for an owner who simply names metrics, such as labor as a percentage of revenue or accounts receivable (AR) aging. Requests like these, along with explicit asks for a dashboard, KPI pack, metrics summary or a report on "sales by location versus last year," are meant to go to one skill in Anthropic's Small Business plugin. That skill is report-builder, whose description says to use it whether or not the word "report" comes up.